**Q: Our computers went from Claude Desktop 20.10192.0 to 20.10192.1 on the same day. Did the SSH side change? I look after our SSH hosts.**

The two releases listed the same SSH components. Claude Desktop v20.10192.0 and v20.10192.1 both came out on 2026-12-29, and both bundled Claude Code 2.1.358. For administrators of SSH hosts, each gave SSH helper version `b1ed95ffed62b0c8bc4407649cafdd5df48a5df8` and the same SSH host launcher contracts: 1 for sessions and 2 for plugin commands.

Version 20.10192.1 was published as an update to 20.10192.0 and had no separate feature list. The release notes of 20.10192.0 applied to it too, so the additions and changes reported for 20.10192.0 also described 20.10192.1.